**The `passthrough` value in user profile creation**

`passthrough` is the `access_type` value for an end customer who buys API access from the platform. It applies when creating a user profile for Enterprise Frontier Safeguards (EFS, beta) on Claude Models on Google Cloud (Google managed). Java and PHP spell the field `accessType`; C# and Go use `AccessType`. In the Python SDK:

```python
profile = client.beta.user_profiles.create(
    name="Example Co",
    access_type="passthrough",
    policy_attestations={
        "efs_edc_20261119": {
            "type": "list",
            "eligibility_list_id": "elst_011CZkZEw1jJdr7oATSiWoB2",
        },
    },
    workspace_id="wrkspc_01JwQvzr7rXLA5AGx3HKfFUJ",
    betas=["platform-efs-attestation-2026-11-05"],
)
```